**How the advice-handling block weighs advice against evidence**

The advice-handling block, which Anthropic suggests for coding executors using the Claude API's beta advisor tool (`advisor_20260301`), tells the executor model to give the stronger model's advice serious weight. Adaptation is warranted when a followed step fails empirically, or when primary-source evidence contradicts a specific claim, as in "the file says X, the paper states Y". A passing self-test is treated differently: it suggests the test does not check what the advice is checking, and it does not show the advice is wrong.